The **Artifacts** row in Claude Code's `/config` menu controls the Artifact tool, which publishes session output as a private web page on claude.ai. When you turn the row off, Claude Code writes `enableArtifact` to your user settings (`~/.claude/settings.json`) and clears the deprecated `disableArtifact` key. A separate per-session override exists: `CLAUDE_CODE_DISABLE_ARTIFACT` set to `1` turns the tool off for one session.